**Deleting a user profile: the workspace precondition**

User profile deletion on Claude Platform carries a precondition when the profile, the `uprof_` record for one end customer, is attached to a workspace. The workspace must be archived first, and only then can the profile be deleted. Archiving is irreversible, so the workspace can't be brought back afterward. A profile becomes attached when its ID is set as `user_profile_id` in Create Workspace or Update Workspace.